**Claude Code's v2 MCP runtime and token endpoints**

The v2 runtime for MCP in Claude Code limits, by default, where an OAuth token request goes. It sends the request only to a token endpoint that is served over HTTPS or located at one of four addresses:

* `localhost`
* `*.localhost`
* `127.0.0.1`
* `::1`

When the endpoint uses `http://` at any other address, Claude Code stops before sending the request. Versions before v2.1.348 refused `http://` at `*.localhost` as well.